Branching logic that decides what to do after a response ends needs two more cases once a Claude Opus 4.1 or earlier application targets Claude Fable 5.2 through the Messages API. While updating it, compare the application's prompts with Anthropic's prompting best practices, and drop two old beta headers:

```text
output-128k-2025-02-19
token-efficient-tools-2025-02-19
```

The two new cases are stop reasons, which report why the model finished responding. Their values are `model_context_window_exceeded` and `refusal`.